**Decision guide: choosing a platform for programmatic tool calling by model**

Programmatic tool calling lets Claude call your tools from code that runs in the code execution container. It's offered through the Messages API on the Claude API, Claude Platform on AWS, Claude Models on Google Cloud (Anthropic managed), and Microsoft Foundry (hosted on Anthropic). If your model is already fixed, these questions narrow down the platform.

**Is the model Claude Mythos Preview?** Use the Claude API. None of the other three platforms lists Claude Mythos Preview for this feature.

**Is it Claude Mythos 5.2, Claude Mythos 5.1 or Claude Mythos 5?** Three platforms qualify: the Claude API, Claude Models on Google Cloud (Anthropic managed), and Microsoft Foundry (hosted on Anthropic). Claude Platform on AWS lists no Mythos model for programmatic tool calling.

**Is it a Haiku model?** Claude Haiku 5.5 is the sole Haiku model listed, and all four platforms support it. Claude Haiku 4.5 is not a substitute. It accepts the `code_execution_20260120` tool version and later ones, yet it has no support for programmatic tool calling.

**Is it a Fable, Opus or Sonnet model?** Any of the four platforms works for Claude Fable 5.2, Fable 5.1 and Fable 5; for Claude Opus 5.6, Opus 5.5, Opus 5, Opus 4.8, Opus 4.7, Opus 4.6 and Opus 4.5; and for Claude Sonnet 5.6, Sonnet 5.5, Sonnet 5 and Sonnet 4.6.

Once the model and platform are settled, include the code execution tool in the request at version `code_execution_20260120` or later, which programmatic tool calling requires.